Merging duplicates, replacing entries that have gone stale, and surfacing new insights are three results of one memory operation in Claude Managed Agents, Anthropic's managed agent harness. The operation works from a memory store that already exists and from past session transcripts, and its product is a reorganized output store. It became available on May 6, 2026 as a research preview, by access request and with the `dreaming-2026-04-21` beta header. Anthropic calls each such run a dream.